`mcp.storeconnect.com` is the host reached by a connector that ships inside a Claude marketplace plugin for building, reviewing and operating StoreConnect storefronts and point of sale. That connector carries the label Storeconnect, with the short description "Connects to mcp.storeconnect.com". The plugin that bundles it, alongside skills, commands and specialist agents, is StoreConnect Agent Skills.